The string `"code_execution_20260120"`, placed in the `allowed_callers` array of a Claude API tool, grants access to code that runs inside a code execution sandbox of version `code_execution_20260120` or later. Calling tools from sandbox code this way is known as programmatic tool calling. The value may sit next to `"direct"`, so both the model and sandbox code can use the tool:

```json
"allowed_callers": ["direct", "code_execution_20260120"]
```

One restriction applies to user-defined tools: if the definition sets `strict: true`, it can't list a code execution caller.